**We're moving a Claude Managed Agents workload from a cloud environment to `self_hosted`. Our sessions mount a few files, a GitHub repo and a memory store. Will all that carry over unchanged?**

Don't assume so. A self-hosted sandbox, created with `config: {type: "self_hosted"}`, executes tools in a container that you control, and two areas work differently there than in a cloud environment. The first is resource mounting, which covers both `file` and `github_repository` resources. The second is memory stores, the `memory_store` resources that give an agent persistent memory across sessions.

Your sessions use all three kinds, so check each one against self-hosted behavior before you switch. Outputs change as well: a self-hosted sandbox has no `/mnt/session/outputs/`, and its worker doesn't upload deliverables, so you collect those files yourself.